**Design note: budgeting input tokens for an advisor-assisted agent**

*Context.* Our coding agent uses the Claude Messages API with the beta advisor tool (`advisor_20260301`, header `advisor-tool-2026-03-01`). A cheaper executor model does the work and consults `claude-opus-5-6` as its advisor. Advisor calls are billed at the advisor model's rates, so we estimate them separately.

*Estimating.* Counting tokens on a request that includes the advisor tool gives only the input for the executor's first iteration. It says nothing about the advisor's share. For a rough figure, we count the same messages again with the advisor as `model`, using the Python SDK:

```python
estimate = client.beta.messages.count_tokens(
    model="claude-opus-5-6",
    messages=messages,
)
```

Here `messages` is the list we would send to the executor. Over HTTP, the equivalent is `POST /v1/messages/count_tokens`.

*Where the spending pays back.* On coding and agent tasks, the advisor yields higher intelligence at similar cost when it cuts the total number of tool calls and shortens the conversation. We therefore target two moments. The first call comes early, once a few exploratory reads are in the transcript. For difficult tasks, a last call comes after file writes and test outputs have been recorded.

*Context editing.* Context editing removes older content from a long conversation, and two of its strategies interact with the advisor. We leave out `clear_tool_uses`, because it is not fully compatible with advisor tool blocks. We set `clear_thinking` to `keep: "all"`, because other values cause misses in the advisor-side cache (enabled through `caching` on the tool definition). Those misses would leave advice quality untouched but would make each affected call more expensive.